**The `key_hash` prefix inside a checkpoint signature value**

`key_hash` occupies the first 4 bytes of the decoded base64 value on a checkpoint signature line in the Access Transparency transparency log (beta, Compliance API). It points to the entry of the verifier key set, served by `GET /v1/compliance/transparency_log/keys`, whose key checks that line. All bytes after those four are the signature itself. Two kinds of line are ignored by a verifier: one whose name differs from the verifier's own origin (the log's fixed name), and one whose key hash the verifier does not hold.